**My understanding is that the ACME Travel portal in anthropics/commerce-agents shouldn't stage a big base-rate cut just because the merchant asks for it. Correct?**

Correct, when the cut is past the per-change limit. The travel README describes a good answer to the prompt "Take the Baixa guesthouse's base rate down to $89 for the shoulder season." According to the README, the agent should read the pricing context and see that $89 is a 29% move, which exceeds the per-change limit, so the change is not staged. It should then offer alternatives: the lowest base rate that the limit allows, or $89 as a date-bound promotion on the soft weeks.